Val Town is a plugin listed in the Claude marketplace on claude.com. Its listing gives its purpose as "Build and deploy on Val Town." The plugin is a bundle of two kinds of components. One is the Val Town MCP server, and the other is a set of platform skills that deal with features of Val Town such as HTTP vals, SQLite and email. Both come packaged in the same plugin.